**Do I need a special header for the Claude Tag API? I'm wiring it into our internal tooling and assumed it was generally available like the rest of what we use.**

It isn't generally available. The Claude Tag API is in beta, and its beta header is `experimental-claude-tag-2026-10-21`. Copy that string exactly, including the date at the end.

Check eligibility before you build the integration, too. Only Claude Enterprise organizations can use the Claude Tag API. The header doesn't change that condition, so confirm that your organization is on Claude Enterprise first, and then add `experimental-claude-tag-2026-10-21` as the beta header in your tooling.